Two of Hamid's company guidelines disagree about wording on a screen, and as product owner he wants to know what a Claude-written spec should do with that.

Claude Academy's AI-native SDLC playbook shows such a case in its example spec.md, written for an insurer's claims portal. The organization's policies are loaded as skills, and the prompt tells Claude to describe concerns, especially where it cannot satisfy contradicting policies. Concern 2 reads:

```markdown
2. The portal-ux skill says every status shows a date. The brand-voice skill says
   never to state a payment date as a commitment. I cannot satisfy both as written.
   Proposed label: "Estimated date". Owner: compliance.
```

The entry names both skills, says they cannot both be met as written, proposes a label and assigns the concern to compliance. Hamid would resolve such an item with its owner before engineering sees the spec.